Mei is writing a TypeScript assistant for a bike shop that lets Claude, reached through Google Vertex, look up stock by calling functions she wrote. She has built her own plumbing for running those calls and suspects that the SDK ships something ready-made. Her installed version is 0.12.0.

The Anthropic TypeScript Vertex SDK covered this ground in two steps. Support for tools, the feature her assistant already relies on, was added in version 0.4.0 on 2024-05-30. Client support for the `toolRunner` helpers followed more than a year later, in version 0.14.0 on 2025-09-17. Version 0.12.0 falls between those releases, which explains why tools work for Mei while the helpers are missing. She upgrades to 0.14.0 and evaluates `toolRunner` as a replacement for her own plumbing.